**Decision guide: which request deletes a session resource on your platform**

Deleting a resource from a Managed Agents session is a beta operation available through the Claude API, Claude Platform on AWS and Google Cloud (Anthropic managed). In all three forms below the method is DELETE, the URL ends in `/v1/sessions/$SESSION_ID/resources/$RESOURCE_ID`, and the request sends `anthropic-version: 2026-10-21` and `anthropic-beta: managed-agents-2026-04-01`. The host, the credentials and the workspace handling differ.

**If you call the Claude API directly with an API key,** send the bodyless request to `https://api.anthropic.com/v1/sessions/$SESSION_ID/resources/$RESOURCE_ID` with `Authorization: Bearer $ANTHROPIC_API_KEY`.

**If you use Claude Platform on AWS,** the URL is `https://aws-external-anthropic.$AWS_REGION.api.aws/v1/sessions/$SESSION_ID/resources/$RESOURCE_ID`. Have curl sign the request with `--aws-sigv4 "aws:amz:$AWS_REGION:aws-external-anthropic"` and `--user "$AWS_ACCESS_KEY_ID:$AWS_SECRET_ACCESS_KEY"`. Add `x-amz-security-token: $AWS_SESSION_TOKEN` and `anthropic-workspace-id: $ANTHROPIC_AWS_WORKSPACE_ID`.

**If you use Google Cloud (Anthropic managed),** authenticate with `Authorization: Bearer $(gcloud auth application-default print-access-token)` and call:

```
https://claude.googleapis.com/v1/projects/$ANTHROPIC_GOOGLE_CLOUD_PROJECT/locations/global/workspaces/$ANTHROPIC_GOOGLE_CLOUD_WORKSPACE_ID/invoke/v1/sessions/$SESSION_ID/resources/$RESOURCE_ID
```

The workspace ID is the detail to move when porting a script between the two clouds. The AWS request names the workspace in a header, `anthropic-workspace-id`. The Google Cloud request names it in the path, as the segment `workspaces/$ANTHROPIC_GOOGLE_CLOUD_WORKSPACE_ID`, and sends no workspace header.